**Q: I enabled thinking, ran a little test prompt, and got no thinking block whatsoever. Did I break something, or is this a bug?**

Probably neither. Thinking on Claude Sonnet 5.5 (`claude-sonnet-5-5`) is adaptive, and adaptive thinking may be skipped entirely when the request is easy and the effort is lower. Effort is the setting that controls how hard the model thinks.

Try raising it with `output_config={"effort": "xhigh"}`, which is above the default of `high`. The Claude Cookbook notebook on extended thinking with tool use does this: `xhigh` makes its small examples reliably produce thinking blocks to inspect. To read text in those blocks, also pass `thinking={"type": "adaptive", "display": "summarized"}`, since the default display on this model leaves the text empty.